**Worked example: a solo lawyer sets up the product-legal plugin**

Consider a lawyer who practices alone and advises a software company on product launches. She runs the `cold-start-interview` skill of the product-legal plugin, which Anthropic publishes in the anthropics/claude-for-legal repository on GitHub.

*The setting.* Asked about her practice setting, she picks solo / small firm (no hierarchy). The choice matters beyond the interview, because it feeds the escalation matrix, the scheme every skill in the plugin uses to decide where an issue goes. For her, "escalate" maps to "consult outside counsel." An in-house user would have been asked about GC (general counsel) routing, and a clinic user would be routed to a supervising attorney.

*The reworded questions.* Since nobody sits above her, the skill tells Claude to skip the escalation-chain questions. She is not asked "who approves above your threshold." The question she gets is "when do you call in outside counsel or a colleague for a second opinion." Her practice profile therefore maps escalation to *consult* and not to *route for approval*. Where an in-house lawyer would say what the GC asks in every review, she answers "what do you always double-check before shipping."

*The company.* Part 1 of the interview, "The company," is allotted 3-4 minutes and opens with what the company does. According to the skill, no other context is more important, since a SaaS vendor, a hardware distributor and a services firm have completely different playbooks. She has two ways to answer. One is to paste a link to the company website, "about" page, Wikipedia article or latest 10-K and let Claude extract what it needs. The other is a one-sentence version covering what is sold, to whom, and how (direct sales, channel, marketplace or subscription). She chooses the second and writes that the company sells scheduling software to small businesses by subscription.